**`owner_type`, `source` and `limit` on the marketplace list**

`owner_type` and `source` are the filters of `GET /v1/organizations/plugin_marketplaces` in the Claude Enterprise Plugins API. Without them, the response mixes the organization's marketplaces with members' personal ones. `owner_type` takes `organization` or `user`, and `source` narrows by the marketplace's source, whose values are `manual`, `github`, `gitlab` and `public_git`. Results are sorted by `created_at` descending, and `limit` may be anything from 1 to 1,000.